`ResponseFormat` is the string enum that the Python MCP Server Implementation Guide uses to let a tool offer more than one output format. The guide is a reference file of the mcp-builder skill in Anthropic's anthropics/skills repository. The enum has two members, and a Pydantic input model exposes it as a `response_format` field whose default is Markdown.

```python
from enum import Enum

class ResponseFormat(str, Enum):
    '''Output format for tool responses.'''
    MARKDOWN = "markdown"
    JSON = "json"

class UserSearchInput(BaseModel):
    query: str = Field(..., description="Search query")
    response_format: ResponseFormat = Field(
        default=ResponseFormat.MARKDOWN,
        description="Output format: 'markdown' for human-readable or 'json' for machine-readable"
    )
```